# How to cut a release of the validate-plugins action

The validate-plugins action is a composite GitHub Action in the repository anthropics/claude-plugins-community, stored under `.github/actions/validate-plugins`. It runs CI validation for Claude plugin marketplace repositories. Its RELEASING.md file lays out a release in five steps, and every step after the merge depends on one value: the SHA, or commit hash, of the merge commit.

**Step 1. Merge.** Merge the changes to `main`.

**Step 2. Record the SHA.** Note the merge commit SHA:

```
git rev-parse HEAD
```

**Step 3. Tag the commit.** Create an annotated tag on that SHA and push it. The `-a` flag makes the tag annotated, and the name follows the pattern `validate-plugins/vX.Y.Z`, where `X.Y.Z` is the version number:

```
git tag -a validate-plugins/vX.Y.Z -m "..." <SHA> && git push origin --tags
```

**Step 4. Update the documentation.** Change the "current SHA" line in the usage block of the action's README to the new value.

**Step 5. Move the consumers forward.** Open pull requests against the repositories that consume the action, each one bumping the SHA that the repository has pinned.

A maintainer should not hand the tag from step 3 to consumers as a version to install. RELEASING.md states: "The tag exists for human reference only." A consuming workflow names the action on its `uses:` line, and that line takes the commit SHA rather than the tag. The pull requests in step 5 therefore change a SHA.